Intent prioritization is the remedy for support interactions that contain more than one issue. When a customer presents multiple issues at once, Claude might have difficulty identifying the primary concern and might misclassify the ticket. Clarifying in the prompt how intents are prioritized lets Claude better rank the intents that it extracts and pick out the main one. The advice applies to ticket classifiers on the Claude API such as Anthropic's example, which uses `claude-haiku-5-5`.